A researcher who wants structured training in doing scientific work in an AI-fluent way, and who has roughly 3 hours to spend, can find it on Claude Academy. The material is split into 40 lessons. Learners should know beforehand that no completion badge is awarded at the end. The program is named AI Fluency for Scientists, and it carries a beta label.